**If I want to confirm an API detail while using launch-your-agent, what should I treat as authoritative?**

Use the Claude Managed Agents documentation. The README of Anthropic's launch-your-agent repository names it as the source of truth for the API and links to it at https://platform.claude.com/docs/en/managed-agents/overview. The repository does carry its own API material, such as verified API call shapes in the main skill's references and an inventory of primitives and limits in `cma-primitives.md`, taken from the public docs. It is also a reference implementation that is not maintained, and the README gives the authoritative role to the documentation.